The `tasks/list` response in SEP-1686 (Tasks), the Model Context Protocol proposal created 2025-10-20, returns a `tasks` array plus an optional `nextCursor` string that is omitted once no results remain. Each entry carries `taskId`, `status` and `keepAlive`, with `pollFrequency` and `error` optional. Both durations are in milliseconds, and a `null` `keepAlive` means unlimited retention. SEP-1686 is a historical record of the experimental tasks feature in the `2025-11-25` specification.

```typescript
{
  tasks: Array<{
    taskId: string;
    status: TaskStatus;
    keepAlive: number | null;
    pollFrequency?: number;
    error?: string;
  }>;
  nextCursor?: string;
}
```